An absent value and a `null` are different from a zero, and hand-written `ToParam` code in the Anthropic SDK for Go has to preserve that difference for optional scalar fields (`param.Opt[T]`). The repository's review rules, in `REVIEW.md` of anthropics/anthropic-sdk-go, also object to switching on the type from `AsAny()` just to read a field that is already on the union. Both are Important findings. For the optional field, the call that preserves the distinction is this one:

```go
paramutil.ToOpt(r.X, r.JSON.X)
```